**We built a desktop agent on `computer_20250124` ages ago. I assume Claude Sonnet 4 and Claude Sonnet 4.5 are still fine to run it on?**

On Anthropic-operated platforms they aren't, because both are retired there. The `computer_20250124` version of the computer use tool (beta, header `computer-use-2025-01-24`) is paired with five models: Claude Sonnet 4.5, Claude Haiku 4.5, Claude Opus 4.1, Claude Sonnet 4, and Claude Opus 4. Four of them are retired on Anthropic-operated platforms: Claude Sonnet 4.5, Claude Opus 4.1, Claude Sonnet 4, and Claude Opus 4.

If you're weighing a move to the later `computer_20251124` version, note that one of its models, Claude Opus 4.5, is deprecated on those same platforms. Partner-operated platforms decide their own retirement schedules, so their dates may differ.